`user.message` content counts as your intent under the `auto` permission policy in Claude Managed Agents (beta), even when it is untrusted end-user input that your application relays. Since the server weighs intent when evaluating a tool call, that input can lead it to allow the call. Set `always_ask`, which makes each call wait for approval, on any tool you would not let that end user run without review. For example, as an item in a toolset's `configs` array in Python:

```python
{"name": "bash", "permission_policy": {"type": "always_ask"}}
```